**How to make a Claude app eval survive a crash**

These steps apply to an eval runner, the script that runs a Claude-powered app over a set of test cases and grades the outputs. A "rep" is one repetition of a case, so the pair (case, rep) identifies one result.

1. **Write rows as cases finish.** Append each result to `results.jsonl` the moment its case completes. A runner that saves everything in one batch at the end loses all finished work if it dies mid-run.

2. **Key resume on (case, rep).** Resume should be idempotent at that key: after a restart, the runner skips exactly what is already written. It must never emit a duplicate-rep row whose score came from one call and whose transcript came from another.

3. **Keep harness failures out of `results.jsonl`.** A harness failure is a breakdown in the plumbing rather than a graded answer from the model. Send these to an errors sidecar, `errors.jsonl`. A failure row sitting in the `(case, rep)` slot would look finished, and resume would never re-run that case. Graded outcomes such as refusals are different: their failure class belongs in `grade` or in the row's `meta`.

4. **Only append to the sidecar.** Across resumes, `errors.jsonl` gains one line per failed attempt, so the same `(case, rep)` can appear several times. Old lines stay in place, because a later success in `results.jsonl` supersedes them.

5. **Record spend on error rows.** If the call completed before the attempt failed, put its `model` and `usage` on the error row and include that usage in spend accounting. The call was billed whether or not it produced a score.